**Q: I'm new to this. Claude's modernization plugin produced a file of business rules from our old system. Should a developer check it, and where do you even begin?**

For `BUSINESS_RULES.md`, the README of the Code Modernization plugin for Claude Code suggests a business expert per domain as the reviewer. The file lists the business rules that the plugin extracted from the legacy code, and it is followed by the `modernize-review` command.

The README also says where to begin: start with the P0 rules, which are the critical ones among the rules found, and with the closing question list. If the system covers several business domains, the suggestion is one expert for each domain.